**Q: What do I need in place before starting a Zoom Video SDK project?**

Three prerequisites are listed by the `build-zoom-video-sdk-app` skill, which belongs to the partner-built Zoom plugin in Anthropic's knowledge-work-plugins GitHub repository. You need Zoom Video SDK credentials from the Zoom Marketplace, an SDK Key and Secret, and a web development environment. If you also need help with OAuth or signatures while setting up, the skill refers you to the separate `zoom-oauth` skill, which covers authentication flows.